The Data Processing Addendum (DPA) is an Anthropic document that is automatically incorporated into the Commercial Terms of Service. It belongs to the privacy and data handling topics that Claude Enterprise administrators can review. Related topics include data ownership for organizational plans, data deletion for Enterprise, and the Data Processor vs. Controller clarification of GDPR roles in Anthropic's data handling.